`read:project_tags` and `write:project_tags` are Enterprise Admin API key scopes for the Admin API for project tags, which is in beta. `read:project_tags` reads the organization's tags, each tag's list of values, and the tags set on each project. `write:project_tags` adds values to a tag's list and sets or removes the tags on each project. Both act on projects across the organization, including private projects.